**I'd like to show progress token by token while the Claude API writes a compaction summary. Does it stream the way text does?**

No, the summary comes in one piece. With threshold compaction (beta, header `compact-2026-01-12`, edit type `compact_20260112`), which summarizes older context at a token trigger, a streamed `compaction` block produces three events. First is `content_block_start`. Next is exactly one `content_block_delta` carrying the entire summary, with no partial chunks before it. Last is `content_block_stop`.

Incremental summary text therefore isn't available for a progress display. You can show a "compacting" indicator when the start event arrives and clear it on the delta or stop event. That delta's type is `compaction_delta`, whereas text blocks use `text_delta`.